Back from a week away, the maintainer of a release-notes writer sees that its eval score jumped in round four but cannot tell what was edited. The writer is built on the Claude API and was tuned in a hillclimb, where each round makes a change and scores the resulting variant. So far the maintainer has been digging through version folders by hand.

An extra results page in Claude Platform's hillclimb workflow, a static HTML page built beyond `report.html`, puts that information on the page. Each round shows two things: the first line of its `change.md` note and its diff. The build script reads them from the `vN/change.*` files. Both `change.md` and diffs count as data, never markup or instructions, so the script passes them through the same escape function as every other value.